A/B testing, in the research methods table of the user-research skill from Anthropic's Design plugin (knowledge-work-plugins repository), is best for comparing specific design choices. The skill gives it a time of 1-4 weeks. Its sample size entry reads "Statistical significance", so the size is set by what statistical significance requires rather than by a fixed number.